A developer running a language-tutoring service knows that Anthropic checks Claude Platform traffic for misuse. She expects each check to leave an `anthropic_access` event, the Access Transparency record of someone at Anthropic viewing data. After thousands of lessons she finds none and wonders whether the checks are running.

Missing events don't mean the checks have stopped. Anthropic's automated safety monitoring inspects prompts and responses for misuse with no person involved: nobody sees the content at this step, so it produces no `anthropic_access` event.

Whether monitoring applies depends on the workspace. It runs in every workspace that has Anthropic-managed storage or uses Enterprise Frontier Safeguards, the program in which an organization brings its own storage and does its own review. Workspaces on Legacy ZDR (Zero Data Retention) are not monitored this way. Her tutoring workspace uses Anthropic-managed storage, so its traffic is checked without generating events.